Twenty cents per million tokens can come from two different calculations: 5% of Claude Opus 5.6's $4 input price, or 2.5% of Claude Fable 5.2's $8 input price. The 2.5% rate also applies to Claude Mythos 5.2, Fable 5.1, and Mythos 5.1, and the 5% rate also applies to Claude Opus 5.5, Sonnet 5.6, and Sonnet 5.5. Other Claude models use 10%. These model-specific percentages set the price of a prompt cache read.